A student building a flashcard app has the address for downloading her bulk Claude answers and has her secret key stored in an environment variable. What she lacks is the place in the request where the key belongs.

She is calling Retrieve Message Batch results on the Claude API at `api.anthropic.com`, the endpoint that streams each request's result in a Message Batch as a line of a `.jsonl` file. The curl example for this endpoint authenticates by sending the API key as a bearer token, meaning the word `Bearer` followed by the key in the `Authorization` header:

```bash
curl https://api.anthropic.com/v1/messages/batches/$MESSAGE_BATCH_ID/results \
    -H 'anthropic-version: 2026-10-21' \
    -H "Authorization: Bearer $ANTHROPIC_API_KEY"
```

This form is the Claude API one. The Claude Platform on AWS example uses AWS SigV4 signing, and the Google Cloud (Anthropic managed) example uses a bearer token produced by `gcloud`.